Four tools make up what Claude can call when it helps a licensed professional with a state licensing-board matter through one read-only educational MCP server. They are named `find_relevant_guide`, `get_resources`, `get_board_guidance` and `get_response_letter_guidance`. The server that exposes this set is BoardWise, listed as a plugin on the Claude marketplace, and its listing notes that responses are educational information of a general kind and do not amount to legal advice.